A user who wants to understand a concept, follow a tutorial, work out a configuration or check best practices for a Microsoft technology needs the relevant official documentation. Claude's Microsoft Docs plugin, which draws on learn.microsoft.com, has a skill that guides lookups of these four kinds. That skill carries a name close to the plugin's own: microsoft-docs.